**Troubleshooting a tool-using Claude agent with thinking**

These entries apply to an agent on Claude Platform that combines adaptive thinking with tool calls.

**Symptom: the agent works through many tool calls without telling the user anything.**
Track the silence in application code. Count each tool-calling step in which the agent gives no update. To break the run, send a turn-scoped system message (a system message scoped to a turn) that asks Claude to report its progress. Anthropic's example "Reminding a quiet agent to send progress updates" demonstrates the counter and the reminder.

**Symptom: you are unsure whether your loop treats Claude's reasoning properly around tools.**
The combination itself is supported: adaptive thinking can accompany one tool call or several. The part to inspect is your handling of thinking blocks, the blocks used to work with Claude's reasoning, since they must be passed back correctly when tools are involved. Compare your loop with the cookbook recipe "Use thinking with tools". If the aim is reasoning that lasts from one turn to the next, also compare it with the small inventory agent in "Build an agent that thinks across tool calls", which reasons between calls and keeps that reasoning across turns.

**Symptom: you do not know how the effort level affects tokens or time for your prompt.**
Measure it. Pick one prompt and leave it unchanged. Send it at every effort level, note the tokens and the elapsed time for each run, and set the results side by side. The example "Comparing effort levels" follows this procedure.